**Memo to the organization Owner: please hold Send file content for now**

You asked whether our AI security server, the HTTPS service that returns allow or deny verdicts for Inference hooks in our Claude Enterprise organization, is ready for **Send file content**. It isn't yet, because it accepts request bodies only up to 20 MiB.

With that setting on, a file frame (the request that the beta file checks send before an upload is stored or reaches Claude) can carry the file itself. Such a frame is about a third larger than the file, and requests aren't compressed. At the default 30 MiB file size limit, we could receive about 40 MiB, twice what we accept. Today's file frames have no content and are small.

If we answer an oversized frame with HTTP `413`, that is a webhook failure and not a deny. Under **Allow the request**, the file would proceed uninspected. Outside shadow mode, these failures also count toward the circuit breaker, and a trip stops prompt checks too.

There are two ways forward:

1. We raise our body limit to 64 MiB, the most that a frame of any kind can reach. Many servers ship with far lower defaults, so we will check every component that handles the request.
2. You lower **Largest file size (MB)** until file frames stay under what we accept. For a 20 MiB body limit, that means files somewhat under 15 MiB.

The second option has two consequences. Anthropic can refuse a file over the size limit without sending a frame, so we may never see those uploads. Prompt frames also stay the same size, since the setting doesn't shrink them.

We recommend the first option and will confirm when the new limit is live.